**Decision guide: does your topic belong to the MCP Inspector V2 Working Group?**

The Inspector V2 Working Group (WG) of the Model Context Protocol (MCP) community has a defined scope. These questions help you place a topic before raising it.

*Is it about one of the Inspector front-ends?* The browser-based Web Inspector UI (Mantine and TypeScript), the command-line CLI Inspector and the terminal-UI TUI Inspector are all in scope. They are part of the `modelcontextprotocol/inspector` repository, and the CLI and TUI share Inspector Core, the group's shared-code architecture.

*Is it about the protocol, an SDK or a server?* Three areas are out of scope: the core MCP specification, maintenance of MCP SDKs in TypeScript, Python or any other language, and MCP server implementations.

*Does it touch a neighboring group?* Four related groups share a boundary with Inspector V2:

- The SDK WG is involved because Inspector Core consumes the TypeScript SDK, and adopting SDK V2 requires coordination.
- The MCP Apps WG shares ground on client/app ergonomics and inspection workflows.
- The Authorization IG relates to the authentication flows that Inspector exercises when it connects to protected servers.
- The Registry WG relates to the discovery and metadata surfaces that Inspector presents to users.

*Where do you raise an in-scope topic?* The primary channel is `#inspector-v2-wg` on the MCP Discord. For asynchronous discussion, use GitHub Discussions in `modelcontextprotocol/inspector`. If you only want to track progress, the group posts quarterly updates to its GitHub Discussions category.